A two-person team is starting a bookkeeping assistant on Claude through Vertex AI. The lead plans to worry about cost and speed after launch and is writing a single chat function that every feature will call.

The Claude Academy course on Vertex AI recommends building prompt caching into chat functions by default, early in development. Most applications reuse the same tool schemas and system prompts across requests, and the performance and cost benefits are significant over many similar requests. In Python, the shared function can include:

```python
if tools:
    tools_clone = tools.copy()
    last_tool = tools_clone[-1].copy()
    last_tool["cache_control"] = {"type": "ephemeral"}
    tools_clone[-1] = last_tool
    params["tools"] = tools_clone

if system:
    params["system"] = [
        {
            "type": "text",
            "text": system,
            "cache_control": {"type": "ephemeral"}
        }
    ]
```

Calls that repeat identical tools and instructions then read them from the cache.